# Code Review: Scoring RAG Answers in Python

**Context.** The change adds end-to-end scoring to a retrieval augmented generation (RAG) pipeline built on Claude, modeled on the Claude Cookbook guide "Retrieval augmented generation" (July 2, 2024).

**Submitted code**

```python
def score(generated_answer, correct_answer):
    return generated_answer.strip() == correct_answer.strip()
```

**Comment 1: exact matching rejects good answers.** The guide has a Claude judge compare the Generated Answer with the Correct Answer. In the recorded run the judge was Claude 3.5 Sonnet, and it looked at substance. It accepted an answer that preserved the critical information without contradiction, even when the text was reworded, expanded or missing a supplementary detail. Two recorded cases would fail the string comparison above:

- One answer gave `gcloud auth application-default login` as the command for authenticating with GCP before accessing Claude models on Vertex AI, then added why authentication is needed. The judge passed it.
- Another covered the three metrics for evaluating a Claude-based classifier: accuracy as the percentage of correct predictions, cost as the average cost per classification, and speed as 95th percentile response time. It elaborated beyond the reference and also passed.

**Comment 2: read the verdict from the judge's XML.** The judge replies in this shape:

```xml
<content><explanation>...</explanation><is_correct>true</is_correct></content>
```

**Suggested replacement**

```python
import re

def parse_verdict(judge_text):
    explanation = re.search(r"<explanation>(.*?)</explanation>", judge_text, re.DOTALL)
    verdict = re.search(r"<is_correct>(.*?)</is_correct>", judge_text, re.DOTALL)
    return explanation.group(1).strip(), verdict.group(1).strip() == "true"
```

Searching the whole reply for the word "correct" would be unsafe, since an explanation for a `false` verdict can say that an answer is "partially correct". The function returns the explanation as well, so failed answers can be inspected.